**Turning off just one plugin that came from claude.ai**

To stop one claude.ai plugin in Claude Code while leaving the others on, you need a `false` for its id in the user-level `enabledPlugins` setting:

```json
{
  "enabledPlugins": {
    "<name>@synced": false
  }
}
```

Two tools write that entry for you. Inside a session, open `/plugin` and use the **Installed** tab. From your shell, run `claude plugin disable <name>@synced`. The exception is any plugin marked as required by your organization, which stays on.